PHP code that builds Claude API messages with positional arguments, content first and role second, has to change when the PHP SDK moves to API version `2026-10-21`. The role now comes first. The shortest fix drops the role and names its class:

```php
UserMessageParam::with('Hello, Claude');
```

That line replaces `MessageParam::with('Hello, Claude', 'user')`. Reversing the two arguments is the other fix, and code that passes arguments by name needs neither. All of this works because `MessageParam::with()` and its beta counterpart `BetaMessageParam::with()` still exist and hand back whichever class goes with `role`.